**Code review question: a teammate's Claude image `source` has only `type` and `data`. Is something missing?**

Yes, `media_type` is absent. To embed an image's bytes directly in a Claude Messages API request, the `source` uses three fields. The first is `"type": "base64"`, which declares the delivery method. The second is `media_type`, which names the format, such as `image/jpeg` for a .jpg file. The third is `data`, which holds the base64-encoded string.

```python
{
    "type": "image",
    "source": {
        "type": "base64",
        "media_type": "image/jpeg",
        "data": image_data,
    },
}
```

Here `image_data` is the encoded image as a string. For another format, set `media_type` to whichever of the other supported values applies: `image/png`, `image/gif` or `image/webp`.